**`/v1/tunnels` on the Claude API**

`/v1/tunnels` is the Claude API path that new MCP tunnel integrations should use in place of the deprecated Admin API endpoint `GET /v1/organizations/tunnels`. Calls to it need two things: the beta header shown below and a WIF token that carries the `workspace:manage_tunnels` scope.

```
anthropic-beta: mcp-tunnels-2026-06-22
```

Both values differ from those of the older endpoint, which uses `mcp-tunnels-2026-05-19` and the `org:manage_tunnels` scope and will be removed after a migration window.